**I opened a plugin's settings in the Claude Code VS Code extension and the secret I saved last week just says "(unchanged)". Do I have to type it again? And will my edits apply?**

No retyping is needed. In the **Configure options** form, sensitive text fields are masked, and **(unchanged)** is how the form displays a secret you saved earlier. Leave that field blank and the saved value is kept, so you can edit other options without touching it. Once you save your changes in that form, the open sessions reload their plugins, and the plugins dialog displays the message **Restart Claude to apply plugin changes**.